**Both AWS routes to Claude look alike to me. Which one keeps Anthropic out of processing the prompts and outputs, leaving AWS as the sole data processor?**

Claude in Amazon Bedrock (`bedrock-mantle`). AWS operates that stack and acts as the data processor, so it is the choice when AWS must hold that role alone.

Claude Platform on AWS doesn't meet that requirement. Anthropic runs it and is the data processor for inference inputs and outputs, while AWS processes billing and identity metadata.

Two caveats apply. Features on Bedrock follow the Amazon Bedrock release schedule, whereas Claude Platform on AWS typically gets them the same day as the Claude API, with some limitations. Also, the data retention requirement for Covered Models, a group that includes Claude Opus 5.6, applies on both platforms.